Who can clear a leftover scheduled task? The user who owns the task can delete it in claude.ai. The need arises with projects in claude.ai's new projects experience, where removing the project ends some of its scheduled tasks but others can continue to run. An administrator who finds a task still active should expect this behavior from Delete project, the Compliance API endpoint restricted to Claude Enterprise organizations.